**Comparison: C++ and C# prerequisites for the Zoom Video SDK for Windows**

The Zoom Video SDK for Windows is a C++ library, and .NET applications reach it through a C++/CLI wrapper. That description comes from `video-sdk/windows`, a skill in the partner-built Zoom plugin that Anthropic's knowledge-work-plugins GitHub repository hosts. The skill centers on C++ integration. It carries the setting `user-invocable: false`, and its trigger phrases are "c++ video sdk", "windows custom video", "video sdk raw data windows", "windows video sdk" and "video sdk windows".

Several system requirements in the skill carry no language condition: Windows 11 or Windows 10 (1903 or later); an x64, x86 or ARM64 architecture, with x64 recommended; Visual Studio 2019 or 2022 in the Community, Professional or Enterprise edition; and Windows SDK 10.0.19041.0 or later. The two paths differ as follows.

| Item | C++ application | C# application |
|---|---|---|
| Workload "Desktop development with C++" (MSVC v142 or v143, Windows 10/11 SDK, optional C++ CMake tools) | Install | Install |
| Workload ".NET desktop development" (.NET Framework 4.8 targeting pack, C++/CLI support) | Listed only for C# | Install |
| .NET Framework | Listed only for C# | 4.8 or later |

C# integration is one entry in the skill's list of SDK features. The same list names live streaming to RTMP endpoints (YouTube is the example given), chat and command channels inside a session, live transcription that turns speech into text in real time, subsessions for breakout rooms, a collaborative whiteboard, and annotations on screen shares.